**Which endpoint pre-creates threads for a workflow run?**

*I want 40 threads ready before my Claude Managed Agents job starts on 40 reports. Also, `workflows.predefined_agents` is empty in my config.*

Your client has nothing to create. A thread is a context-isolated event stream in which one agent runs, and for a dynamic workflow run in Managed Agents (beta) the server creates the session threads as the run's workflow needs them. You describe the 40 reports in a `user.message`, the agent writes the workflow and decides whether to start a run, and threads appear as the work calls for them.

Having no agents in `workflows.predefined_agents` is a valid setup. With no list, the workflow defines every agent that the run uses, and those agents take their system prompts from the workflow and run on the session agent's model.